Channel memory is how Claude Tag keeps a triage correction for an escalations channel. Claude fixes an escalation's severity or owner when someone replies in that escalation's thread, for example by saying that ESC-4472 is a P2 because the customer cannot onboard a new team. When asked to remember the correction, Claude retains it for the channel through channel memory.